**Matching a log line to the connector you tested**

With more than one MCP server behind a Claude Enterprise MCP tunnel, you need the log entry that belongs to the connector under test. Pick it out by hostname: among the `request completed` lines in the log of `mcp-proxy` (the stack's proxy), the connector's hostname sits in the `request_host` field. Success means your MCP server's response was `200` or `202` at the time the request was made, and that response is recorded in the field named `status`.